**What does one member look like in the List Workspace Members output?**

*Before I wire this up, I'm curious what the Claude API actually gives me for each person. Can I see their role in the Workspace?*

Yes, a role appears on the entry. In an example 200 response from the List Workspace Members endpoint, an item in the `data` array looks like this:

```json
{
  "type": "workspace_member",
  "user_id": "user_01WxYzAbCdEfGhJkMnPqRsTu",
  "workspace_id": "wrkspc_01AbCdEfGhJkLmNpQrStUvWx",
  "workspace_role": "workspace_admin"
}
```

The entry's `type` is `"workspace_member"`. Alongside it are a `user_id`, a `workspace_id` and a `workspace_role`, which in this sample is `workspace_admin`. The two IDs and the role shown here are sample values that illustrate the format.